Printing Claude's reply in C# means going through the response's content blocks, because a message from the Anthropic C# SDK carries its content as a collection in `message.Content`. The code visits each block, keeps the ones that are text, and reads `Text` from them. The check that selects text blocks is `block.TryPickText(out var textBlock)`. Below, `client` is an `AnthropicClient` and `parameters` is a `MessageCreateParams`.

```csharp
var message = await client.Messages.Create(parameters);

foreach (var block in message.Content)
{
    if (block.TryPickText(out var textBlock))
    {
        Console.WriteLine(textBlock.Text);
    }
}
```